Inference hooks, available only to Claude Enterprise organizations, operate through a verdict round trip. The data an organization chooses to check, by default prompts and tool calls, goes out to its AI security server, an HTTPS endpoint that the organization selects. The server sends back a verdict of allow or deny, and the content is held for that answer before Claude processes it. The round trip takes place only while the **Enforce verdicts** setting is on. With that setting off, the server is never contacted and nothing is inspected.